To act on behalf of a Zoom user, an app first redirects that person to `https://zoom.us/oauth/authorize` to grant permission. The redirect carries `response_type` set to `code`, the app's `client_id`, its `redirect_uri`, and a `state` value for CSRF protection. In the Zoom plugin's authentication guide (partner-built/zoom-plugin in Anthropic's knowledge-work-plugins repository), a complete Express.js example built on `express`, `axios` and `crypto` makes that value from 16 random bytes encoded as hex and saves it in the session:

```javascript
const state = crypto.randomBytes(16).toString('hex');
req.session.oauthState = state;
```

The handler that does this and issues the redirect is the `/auth/zoom` route.